**Branching on a boolean that Claude extracted, in PHP**

An `if` on `demo_requested` needs a real `true`, but a reply to a raw JSON schema reaches Claude PHP SDK code as JSON text. That text lives in `$message->content`, in the `text` property of an `\Anthropic\Messages\TextBlock`. Decoding it gives an array in which `plan_interest` can be the string "Enterprise" and `demo_requested` the boolean `true`. The function that does the conversion is `json_decode()`, called with `associative: true` on the located block, here named `$textBlock`.

```php
$lead = json_decode($textBlock->text, associative: true);
if ($lead['demo_requested']) {
    var_dump($lead['plan_interest']);
}
```